Four hours into a multi-agent proof search, an algebraist wants to see how far things have got without interrupting the session, and whether anything solid exists yet. She is running `/math-proof:siege`, the multi-agent skill of Anthropic's math-proof plugin for Claude Code, and two files in its run folder (by default under `./math-proof-run/`) answer her. The file `state.md` shows the current round while the run is going. The other matters when the judge, the sub-agent that sets each round's questions, proves its goal and then goes after a stronger one. In that case the result already proved is copied to `result-so-far.md`, where she can read it while the run pursues the stronger claim. Reading these files fits the README's advice to type nothing in the session beyond approvals.